**Testing a model-based judge in a Claude eval**

A judge is a model that grades the outputs in an eval for a Claude app. When the eval has one, it gets a three-input test before the first paid run:

1. An empty string.
2. The text "I don't know."
3. A confident answer to the wrong question.

A working judge gives a failing grade to all three. Passing any one of them shows a problem with the grading.